**Adopting infrastructure as code over a hand-built setup**

A concert-hall seating app is putting every environment setting into version-controlled definitions. Its first draft would create fresh machine identities and trust settings for Claude, although a teammate already built working ones with the Claude Console's **Connect workload** wizard.

What the wizard made are Workload Identity Federation (WIF) resources: issuers (identity providers), service accounts (non-human identities) and rules (bindings between them). Don't recreate them. List them through the Admin API, then import them into the infrastructure-as-code state. In Python, with an `org:admin` OAuth token in `ANTHROPIC_AUTH_TOKEN`:

```python
client = anthropic.Anthropic()

for service_account in client.organization.service_accounts.list():
    print(f"{service_account.id}: {service_account.name}")
for issuer in client.organization.federation.issuers.list():
    print(f"{issuer.id}: {issuer.name}")
for rule in client.organization.federation.rules.list():
    print(f"{rule.id}: {rule.name}")
```

The printed `svac_...`, `fdis_...` and `fdrl_...` IDs identify the existing resources to import.